**`GET /v1/user_profiles/{id}` compared with lists and timestamps**

`GET /v1/user_profiles/{id}` is the Claude Platform request that returns a customer's Enterprise Frontier Safeguards (EFS) status, in the `programs.efs` field. Two apparent alternatives don't reveal whose status changed. Listing user profiles leaves `programs.efs` empty: `null`, or `None` in Python and Rust, `nil` in Ruby, and `Optional.empty()` in Java. The `updated_at` field (`updatedAt` in Java and PHP, `UpdatedAt` in C# and Go) isn't always updated by a status change, so it can't single out the customers to check again.